**Moving Zoom command messaging code from Windows to Linux**

A developer who knows the Windows build of the Zoom Video SDK will expect wide strings of type `const wchar_t*`. Linux does not use them. According to the partner-built Zoom plugin's Linux example in Anthropic's knowledge-work-plugins repository, text there travels as UTF-8 in a `const char*`, and the example passes a `std::string` through `c_str()` when it sends on the command channel:

```cpp
ZoomVideoSDKErrors err = m_cmdChannel->sendCommand(nullptr, command.c_str());
```